To find the system prompt or the configuration of the agent used by the webhook-started provider demos in anthropics/claude-quickstarts, a reader opens one Markdown file. The system prompt is the prose in that file, while the configuration sits in its frontmatter. The file lives in `managed-agents/self-hosted-sandboxes/webhook-demo/`, at the relative path `agents/webhook-demo.md`.